Crossing 100,000 prompt tokens multiplies cache prices by five on one Claude model: 5-minute writes rise from $0.125 to $0.625 per million tokens, 1-hour writes from $0.20 to $1, and cache hits from $0.01 to $0.05. That model is Claude Haiku 5.5. Its predecessor shows no such split in prompt caching prices, since Claude Haiku 4.5 has a single row of $1 input, $1.25 and $2 writes, $0.10 hits and $5 output.